After an interruption, a new Messages API request to a Claude 4.6 or later model has to carry both the saved partial text and an instruction to go on. One user message does both jobs. In Python, with the saved text held in `partial`:

```python
message = {
    "role": "user",
    "content": f"Your previous response was interrupted and ended with {partial}. Continue from where you left off.",
}
```

Here `partial` fills the slot that the sample continuation prompt marks as `[previous_response]`. Interrupted streams that used strict tools or structured outputs get no such message: their output is discarded and the request repeated.